**Kajabi connector for Claude: which tools cover products and offers?**

Five entries in the Kajabi connector's tool list on the Claude marketplace deal with products and offers: `create_course`, `create_coaching`, `create_coaching_session`, `create_download` and `create_offer`. A tool here is a named action that Claude can call in Kajabi through the connector. Coaching appears twice in that group, once as `create_coaching` and once as `create_coaching_session`. These tools line up with the listing's description, which says Claude can build courses and coaching products and manage offers directly inside Kajabi.